Priya and Tom share a sales territory for an events platform but write very differently: she is brief, and he is chatty. Both worry that emails drafted for them will come out in one identical voice. John Albert, a business development rep at Anthropic, suggests in his August 7, 2026 article on his team's use of Claude that each rep can have Claude learn their writing style, so that drafts arrive sounding like the sender. On Anthropic's business development team, each rep creates a profile of their writing style with a voice skill that reads through documents, messages and emails the rep has written. The team's inbox skill, which drafts replies every hour, uses that profile. Following this approach, Priya and Tom would each have Claude learn from their own writing.